**Can I write `model = "claude-opus-5-6"` in an `anthropic_beta_agent` block?** *I assumed a plain string would do.*

Use an object instead. In the Anthropic Terraform provider (beta), the agent's `model` argument holds an `id` field. A small Claude Managed Agents agent looks like this:

```hcl
resource "anthropic_beta_agent" "assistant" {
  name = "quickstart-assistant"

  model = {
    id = "claude-opus-5-6"
  }

  system = "You are a concise, careful assistant."

  tools = [
    {
      agent_toolset_20260401 = {
        configs = [
          { web_search = { enabled = false } },
          { web_fetch = { enabled = false } },
        ]
      }
    },
  ]
}
```

Here `system` is the system prompt, and `tools` lists the built-in toolset `agent_toolset_20260401` with per-tool settings in `configs`. You can add a `description` next to `name` as well. Your organization needs access to Claude Managed Agents to create the resource.